Two teams at a media startup share one capture codebase. One only counts faces on screen and wants to go easy on the processor, while the other produces polished recordings and wants sharp pictures. The Zoom Windows Meeting SDK serves both through `setRawDataResolution`, called on the video helper object, which selects the size of the raw frames. A lower setting costs less CPU and bandwidth, and a higher one gives better quality. The Zoom plugin's raw video capture guide shows both ends:

```cpp
// Lower resolution = less CPU/bandwidth
videoHelper->setRawDataResolution(ZoomSDKResolution_360P);  // Good for analysis

// Higher resolution = better quality
videoHelper->setRawDataResolution(ZoomSDKResolution_1080P); // Good for recording
```

The face-counting team would pick `ZoomSDKResolution_360P`, and the recording team `ZoomSDKResolution_1080P`.